A town clerk's search tool answers questions about a year of council meeting transcripts, roughly 350K tokens in total. It runs on Claude Haiku 4.5, and the developer drops the oldest meetings so that the rest will fit.

The trimming is needed because Claude Haiku 4.5 has a 200K-token context window. Claude Haiku 5.5 (`claude-haiku-5-5`) has a 1M-token context window, enough for the full year in one request. Max output doubles as well, from 64K tokens on Claude Haiku 4.5 to 128K on Claude Haiku 5.5.

Base prices start lower on the newer model. Claude Haiku 5.5 costs from $0.10 input and from $0.50 output per MTok (million tokens), against $1 input and $5 output on Claude Haiku 4.5. Those "from" figures are starting prices, and Anthropic's pricing page covers long-context pricing.